# Two base URLs, one project

A base URL is the fixed prefix to which an API path is appended. Claude Models on Google Cloud (Anthropic managed), the Anthropic-run Claude API reached through a Google Cloud project, has two of them.

The first names a project, a location, and a workspace:

```text
https://claude.googleapis.com/v1/projects/{project}/locations/global/workspaces/{workspace}/invoke
```

A Claude API path goes on the end, which places the Messages API at `.../invoke/v1/messages`. The `{workspace}` segment holds a workspace ID, a value that begins with `wrkspc_`.

The second leaves the workspace out:

```text
https://claude.googleapis.com/v1/projects/{project}/locations/global/claudeOrganization/invoke
```

Three groups of routes use this form: organization-level routes under `/v1/organizations/`, user profile routes under `/v1/user_profiles`, and routes under `/v1/compliance/`.

## How the SDK client builds the URL

The SDK client for this offering, which is in beta, first looks for a base URL that you supplied. Its environment variable is `ANTHROPIC_GOOGLE_CLOUD_BASE_URL`. With none set, the client derives the URL from the project, location, and workspace ID, and the latest version picks between the two forms request by request.

Each input has its own source. Without an explicit value, the project ID comes from `ANTHROPIC_GOOGLE_CLOUD_PROJECT`, and failing that from `GOOGLE_CLOUD_PROJECT`. If both are empty, the client takes the project reported by Application Default Credentials (ADC), Google's mechanism for locating credentials. That fallback works only when the credential type carries a project.

The workspace ID has no default value. Its variable is `ANTHROPIC_GOOGLE_CLOUD_WORKSPACE_ID`, and the client raises an error when the ID is unset and no base URL is set. The three route groups served from the `claudeOrganization` URL don't need a workspace ID at all.